Switching models looked like the obvious reason a furniture assembly helper on the Claude API answered sooner, but the winning setup also lowered effort and turned on caching. Its developer cannot say which move did the work. The removal check of a measured latency search (many speed changes compared on an eval) covers all three. Any sweep setting where the chosen setup differs from the baseline, the setup in use today, counts as a kept change: model, effort, thinking or fast mode. "Removing" such a setting means putting it back to the baseline's value while everything else stays. The helper is therefore run once on the old model, once at the old effort, and once with caching off, since caching gets removed like any other kept change. Each run yields that change's share in seconds, quality and cost per task.